At a retail chain, marketers chat with Claude in the browser while an engineering group calls Claude from code. A developer modeling both in an asset inventory has drawn them as two unrelated accounts and cannot see where shared identity belongs.

The chain is a Claude Enterprise tenant, and such a tenant has one parent organization: the top-level container that centralizes identity. Linked to it are organizations of two kinds. In claude.ai organizations, users chat and store content, which describes the marketers. In Claude Console organizations, users manage Claude API workloads, which describes the engineers.

He redraws the inventory as one parent with linked organizations labeled by kind. The shape matters when calling the Compliance API, the programmatic interface to organization activity and data: with a key that covers the parent organization, its directory endpoints return data from every linked organization of either kind.